A data engineer at a university reaches Claude through Google Cloud (Anthropic managed). She wants to look up one item attached to an agent session and cannot see where her project and workspace are supposed to be named in the request.

Both belong in the URL. For Get Session Resource, a Managed Agents beta endpoint, the Google Cloud (Anthropic managed) address uses the host `claude.googleapis.com`, followed by the project, the location `global`, the workspace ID and `invoke`, and then the usual session path:

```bash
curl https://claude.googleapis.com/v1/projects/$ANTHROPIC_GOOGLE_CLOUD_PROJECT/locations/global/workspaces/$ANTHROPIC_GOOGLE_CLOUD_WORKSPACE_ID/invoke/v1/sessions/$SESSION_ID/resources/$RESOURCE_ID \
    -H 'anthropic-version: 2026-10-21' \
    -H 'anthropic-beta: managed-agents-2026-04-01' \
    -H "Authorization: Bearer $(gcloud auth application-default print-access-token)"
```

The segment `v1` appears twice, once before `projects` and once after `invoke`. This example sends no `anthropic-workspace-id` header; the workspace ID appears in the path.